Read a big-endian `uint16`, take that value as the length of the leaf entry that follows, and repeat until the body ends. This loop parses the binary (`application/octet-stream`) response that holds consecutive leaves, or event records, of the beta Access Transparency transparency log. The layout comes from tlog-tiles, and the resource is called an entry bundle, served by the Compliance API at `GET /v1/compliance/transparency_log/tile/entries/{index}`. Whatever you know about hash tile addresses, partial forms, cache headers, and error codes applies to it unchanged.